An AADSTS code is one part of the error that an already connected member of Claude's Microsoft 365 connector receives when a Microsoft Entra Conditional Access policy blocks them. The error appears when Claude uses a Microsoft 365 tool. Besides the AADSTS code, it contains a note that a Conditional Access policy blocked the request, plus a Trace ID and a Correlation ID. An admin can search for both IDs in Entra.